An esports league's GitOps template bundles each app's credentials with its other manifests so that one sync delivers everything. The developer is adapting it to connect a match-statistics server to Claude Enterprise.

Two Secrets of the MCP tunnel stack must be left out of that bundle, for different reasons.

With the **Setup token** option, the reason is timing. The setup component, which creates the certificate authority (CA) and server certificate, runs before Argo CD applies the Application's manifests. The `tunnel-setup` Secret holding the token is therefore created separately with `kubectl` ahead of the sync.

With **Your own CA**, the reason is pruning. Keeping `tunnel-ca` outside the Application means that an Argo CD prune can't remove it. The developer creates it from the directory that holds the CA files:

```bash
kubectl -n mcp-tunnel create secret generic tunnel-ca \
  --from-file=ca.crt --from-file=ca.key
```

That Secret must remain for as long as the values name it.